A mid-conversation system message is a `{"role": "system", "content": ...}` entry appended to the `messages` list of a Claude API request. It delivers operator instructions that come up after a conversation has begun, such as a mode switch or injected state. Using it in place of an edit to the top-level `system` parameter preserves the cached prompt prefix, and the message carries operator authority. Only models that support the feature accept it. In the Anthropic Python SDK, such an entry looks like this:

```python
{"role": "system", "content": "Terse mode enabled - keep responses under 40 words."}
```